**What goes into the RFQ package that the supplier-quote-request skill in the Claude for Manufacturing plugin produces, and how is it presented?**

The package holds the cover request, the technical package at the verified revision, quantities and the demand picture, the buyer's own delivery requirements (first article date and production schedule), quality clauses, commercial terms, and the response schedule with the mandated bid format. Because it is a controlled document, it uses the plant's own template, never the house style. The skill emits it in the reply between delimiters, even when a copy is also saved to a file, and keeps everything internal outside them:

```
=== SUPPLIER RFQ PACKAGE — SENDABLE ===
…what the supplier receives, and nothing else…
=== END ===
```